**Say a rival drug is already marketed for a different disease but is only in Phase II for the one I care about. My understanding is that asset-comps would list it as Phase II. Correct?**

Yes. In `enumeration.json`, the Phase 1 file of the asset-comps skill in anthropics/life-sciences, a competitor's `stage` refers to the indication of the subject asset, meaning the drug being analysed. The value is one of Preclinical, Phase I, Phase II, Phase III, Under review, Marketed, Withdrawn or Discontinued. Two fields accompany it: `stage_region` says where that stage holds, such as US, EU, China, Japan or global, and `stage_source_url` gives the supporting URL. The marketed status in the other disease would go in `other_stages`, which is reserved for higher stages in other indications or regions, or "none".